**My understanding is that if we run an in-app survey in Claude Enterprise, we can export the answers and tell who said what. Is that correct?**

That's correct. Responses to a Claude Enterprise in-app survey export as a CSV file, and the export includes each person's email, so an answer can be matched to the member who gave it.

You also don't have to wait for the survey to finish before reading results, because responses appear as they arrive. These are the answers that members give on the short survey card, which asks how Claude is helping them and shows up at natural breaks in chat, Cowork and Claude Code.